**What audio format should I bundle with my Claude Code mod for theme sounds? I have a WAV ready.**

You don't bundle a file. Theme sounds in a Claude Code mod use no audio file. You describe each sound as layers of tones and noise, and the Claude Desktop app makes the audio from that description. These two layers give soft noise and three bell notes:

```javascript
{ wave: 'brown', drone: true, gain: 0.2 }
{ wave: 'bell', notes: ['C5', 'E5', 'G5'], step: 0.15, gain: 0.3 }
```

Layers go inside the `sound` object that you pass to `$.theme.set`. For the other waves, fields, and ranges, look up `ThemeSound` in the types for your build. Theme sound plays only in the Desktop app's Code tab and needs Claude Code v2.1.329 or later there.